**Counting page retrievals for a dashboard**

A company selling a competitor-monitoring service wants a dashboard showing how many pages Claude retrieved for each customer. Its first version counts links in customers' messages, which says nothing about how many fetches took place.

The Claude API reports the figure itself. When a Messages API request uses the web fetch tool, the response's `usage` object includes `server_tool_use.web_fetch_requests`, the number of web fetches made in that request. It appears next to `input_tokens` and `output_tokens`:

```json
{
  "usage": {
    "input_tokens": 25039,
    "output_tokens": 931,
    "server_tool_use": {
      "web_fetch_requests": 1
    }
  }
}
```

In this example, the request made one fetch and used 25039 input tokens and 931 output tokens. The service can log all three values from every response and total them per customer in its own database.